Priya has been appointed to speak on behalf of the claude-tag-plugins community at a developer meetup. The talk happens in a rented hall, far from GitHub, and she asks whether the project's behavior rules follow her there.

They do. The Code of Conduct in anthropics/claude-tag-plugins, the repository of plugins that link @claude with SaaS services, applies within all community spaces. It also applies when an individual is officially representing the community in public spaces. Three examples of representing the community are given: using an official e-mail address, posting via an official social media account, and acting as an appointed representative at an online or offline event. Priya's meetup talk matches the third. If she later announced the talk from an official social media account or answered questions from an official e-mail address, the Code would cover those too.